**Typo in the preview type, or something deeper?**

*Python SDK, Claude Managed Agents beta. I passed `event_deltas=["message"]` to get live text and got a 400 that names `event_deltas`.*

The value is the problem. `event_deltas` selects which event types a stream connection previews during generation, and it accepts exactly two strings: `agent.message` and `agent.thinking`. Anything else, including the shortened `message`, is rejected with a 400. Whenever that error names `event_deltas`, compare what you sent against those two values. A request with more than 100 values also returns a 400.

With an existing `client` and `session`, the corrected Python call is:

```python
with client.beta.sessions.events.stream(
    session.id, event_deltas=["agent.message"]
) as stream:
    for event in stream:
        print(event.type)
```